# How to Share and View a Screen with the Zoom Video SDK for Web

These steps follow the Zoom Video SDK for Web API reference bundled with the partner-built Zoom plugin in anthropics/knowledge-work-plugins. Every method below belongs to `Stream`, the SDK's media operations object, written here as `stream`.

**1. Find out which element to use.** `isStartShareScreenWithVideoElement()` returns a boolean that indicates whether to use a video element or a canvas.

**2. Pick share options.** The `ScreenShareOption` interface holds three optional booleans:

```typescript
interface ScreenShareOption {
  requestReadReceipt?: boolean;  // Request read receipt
  secondaryAudio?: boolean;      // Share with audio
  optimizedForVideo?: boolean;   // Optimize for video
}
```

**3. Start and control the share.** Call `startShareScreen(canvas, options?)` to begin. `pauseShareScreen()` pauses it, `resumeShareScreen()` continues it, and `stopShareScreen()` ends it.

**4. Read the sharing state.** `getShareStatus()` returns a `ShareStatus`, an enum whose string values are `'Sharing'`, `'Paused'` and `'End'`. `getActiveShareUserId()` gives the sharer's user ID as a number, and `getShareUserList()` returns the sharers as `Participant[]`. Sharing can be controlled with `setSharePrivilege(privilege)` and, for the host, `lockShare(isLocked)`.

**5. View someone else's share.** Two pairs of methods exist. `startShareView(canvas, userId)` begins viewing and `stopShareView()` ends it. Alternatively, `attachShareView(userId, element?)` and `detachShareView(userId, element?)` attach and detach the share view, and both return `Promise<VideoPlayer>`.

```typescript
const sharerId = stream.getActiveShareUserId();
const sharePlayer = await stream.attachShareView(sharerId);
// later
await stream.detachShareView(sharerId);
```